The maintenance export landed late, an hour after the overnight run finished. A production clerk wants to run the report again but is afraid of leaving two versions of the same day for the managers.

She can re-run it. The `morning-plant-pulse` skill in Claude for Manufacturing is idempotent, which means repeating it does not add anything twice. A re-run for the same production day overwrites that day's record by its key, `<site>_<YYYY-MM-DD>`, and updates the same dashboard. No second record and no second page appear.

The skill expects this situation. Somebody will re-run it, either after a late export lands or because the first run was mistrusted. Two reports for one day are worse than one, it argues, because the meeting then argues about which is right.